**Is there SDK help for running custom tools in a Managed Agents session?**

A custom tool in Claude Managed Agents runs in the developer's own application, and its output has to travel back to the session. Python developers can hand three chores to the SDK: running the permitted calls, delivering their results, and re-establishing the connection. The helper that does this is the session tool runner, obtained from `client.beta.sessions.events.tool_runner(...)` in the beta namespace.

One warning applies to versions. Runners from older releases of the `anthropic` package may go ahead with a call even though it was denied, so the newest release is the one to use.